# Troubleshooting: Claude Ship still bills after usage credits are turned off

**Applies to:** organizations on Team and Enterprise plans that run Claude Ship, the agents for GitHub pull requests. These are Code Review (generally available), plus PR Steward and Claude Approvals (both in public beta).

## Symptom

An administrator switched off usage credits in **Organization settings > Usage**, expecting Claude Ship spending to end. The agents kept working on pull requests, and the organization kept being charged.

## Cause

Every Claude Ship agent is charged for the tokens it uses. The charge goes through the organization's usage credits and is separate from the usage included in the plan. That makes the usage credits setting look like an off switch, but it doesn't work as one. Any agent that is still on continues to run and continues to bill the organization after usage credits are turned off.

## Fix

Stop the charges by turning off the agents themselves, in this sequence:

1. Claude Approvals
2. PR Steward
3. Code Review

The position of Claude Approvals matters. An approval policy is able to start billed reviews even where Code Review is off, so disabling Code Review first can leave review charges coming in. Claude Ship's settings are in **Organization settings > Claude Ship**, which needs an Owner role or the Claude Ship Admin permission.

## A follow-up symptom

**`/ship` and `/steward` still work.** This is expected. Turning off the three agents leaves both commands on. The `/ship` command is the one a developer runs in Claude Code to get a review and fixes locally on one of their own pull requests. If you don't want the two commands available, turn them off as a separate step.